`client.organization.external_keys.validate(external_key_id)` is the Anthropic Python SDK method that validates one of an organization's external keys. Its only listed argument is the ID of the external key. The method calls POST /v1/organizations/external_keys/{external_key_id}/validate, and it returns an `ExternalKeyValidateResponse` rather than an `ExternalKey`. In the example, `client` is the SDK client object.

```python
result = client.organization.external_keys.validate(external_key_id)
```